Reviewing the trigger history of one scheduled deployment in Claude Managed Agents (beta) means listing its run records, which come back page by page. The deployment is selected with the `deployment_id` query parameter on `GET /v1/deployment_runs`, and appending `has_error=true` keeps only failures. This operation is ListDeploymentRuns; it is `client.beta.deployment_runs.list` in Python and `client.beta.deploymentRuns.list` in TypeScript.